Kwame, a bioinformatician, spends his day in the terminal with Claude Code. After an analysis finishes, he wants to look up a scientific template for the methods figure without leaving that session. His terminal happens to be signed in to a personal Claude account, and his work account is the one he uses for chat.

The BioRender connector works in Claude Code, but the setup starts in Claude. First he connects BioRender there: he opens it in the connectors directory, connects it and authenticates with his BioRender account. Next he signs in to Claude Code with the same Claude account. Since his terminal is on a different one, he switches accounts by running:

```
/login
```

Then he restarts Claude Code. Running `/mcp` afterward lets him check that BioRender appears in the claude.ai section of the list.